`/plugin-dev:create-plugin` is the guided workflow command of plugin-dev, Anthropic's Plugin Development Toolkit. It is an end-to-end workflow for creating Claude Code plugins from scratch, and the README compares it to the feature-dev workflow. A description of the plugin can follow the command name, but it is optional, so the command also runs with no argument.

```bash
/plugin-dev:create-plugin [optional description]

# Examples:
/plugin-dev:create-plugin
/plugin-dev:create-plugin A plugin for managing database migrations
```